**Setup for the Claude Cookbook notebook "Migrating from the OpenAI Agents SDK"**

The Claude Cookbook notebook on migrating from the OpenAI Agents SDK to the Claude Agent SDK (March 9, 2026) installs three Python packages:

```
pip install "openai-agents==0.9.3" claude-agent-sdk python-dotenv
```

Both SDKs run live, so `.env` must contain `OPENAI_API_KEY` and `ANTHROPIC_API_KEY`. The notebook pins `openai-agents` to 0.9.3 because the package is pre-1.0 and its API changes frequently. Anyone who bumps the version should re-verify the `Agent`, `Runner` and `@function_tool` signatures.